Auditing why a Claude app earned a given eval score requires the whole conversation, from system prompt to final reply. The `/claude-api build-eval` workflow stores it as a JSON list of turns. Every turn has `role` and `content`, and may add `thinking`, `name` or `attachments`. Five roles are allowed: `system`, `user`, `assistant`, `tool_call` and `tool_result`. The list for case `<id>` at repetition `<k>` is saved as `traces/<id>_rep<k>.json`.